After an update, a nightly job that Amara runs as a release engineer begins to report failure. The job calls `claude -p` in auto mode, and it now sometimes finishes with exit code 1.

A change in Claude Code 2.1.337 can explain it. That release changed `claude -p` and SDK runs to end with `is_error: true` and exit 1 when auto mode could not check an action. A script that reads the exit code, or a program that reads `is_error`, therefore sees an error whenever such an unchecked action occurs.

Amara can leave this in place and treat those runs as failed. To opt out, she sets an environment variable for the job:

```bash
export CLAUDE_CODE_DISABLE_UNCHECKED_ACTIONS_ERROR=1
```

The opt-out is `CLAUDE_CODE_DISABLE_UNCHECKED_ACTIONS_ERROR` with the value `1`.